What a professor stressed in class is something an outlining tool can't know, and an exception mentioned in a casebook may still lack its details. Anthropic's claude-for-legal law-student plugin flags both situations inline. For a known exception with unresolved detail, the outline shows `[EXCEPTION UNCLEAR — casebook mentions an exception, find the rule]`. For areas where professor-specific emphasis counts, it shows `[CHECK CLASS NOTES — professor may have emphasized something here]`. The skill that places these two markers is outline-builder.